# Troubleshooting: session files and resources in Managed Agents (Go SDK)

These entries apply to Claude Managed Agents, a beta feature, when it is used through the Anthropic Go SDK.

**An output file is missing from the list just after the agent finishes.** Output files can need a few seconds to show up once the session goes idle. List again instead of concluding that the file was never written. Also confirm that the listing is scoped to the right session and passes the Managed Agents beta:

```go
files := client.Beta.Files.ListAutoPaging(ctx, anthropic.BetaFileListParams{
    ScopeID: anthropic.String(session.ID),
    Betas:   []anthropic.AnthropicBeta{anthropic.AnthropicBetaManagedAgents2026_04_01},
})
```

**The loop ends and it is unclear whether listing succeeded.** `files.Next()` advances the iterator and `files.Current()` yields the entry, but a failure is reported by `files.Err()`. Call it after the loop and handle a non-nil result.

**A download returns a 400 error.** Being listed does not make a file retrievable. Each entry has a `Downloadable` boolean, and the download fails with a 400 where it is false. Filter those entries first:

```go
f := files.Current()
if !f.Downloadable {
    continue
}
```

**The IDs for detaching a resource are in the wrong places.** A resource is a file attached to a session. `Resources.Add` and `Resources.List` accept the session ID right after `ctx`, so it is tempting to do the same when detaching. `Resources.Delete` expects the resource ID in that position and the session ID inside the params:

```go
_, err = client.Beta.Sessions.Resources.Delete(ctx, resource.ID, anthropic.BetaSessionResourceDeleteParams{
    SessionID: session.ID,
})
```